Anthropic's ten financial services agent templates, announced on May 5, 2026, keep the firm's staff in charge of what leaves the firm. An agent built from a template does work such as building a pitchbook or closing the books at month-end, and the firm's own team then reviews and approves that work before it goes to a client or gets filed.